**The Model Context Protocol (MCP) roadmap**

The MCP roadmap, last updated 2026-11-16, describes the Core Maintainers' vision for the protocol over the coming six to twelve months. It names the priority areas for the next specification update and beyond, along with the deliverables expected from Working Groups and Interest Groups. Its contents reflect current thinking and are not firm commitments. Priorities may shift, an item may be delivered differently than described or deferred, and work that the roadmap never lists may still be included in the release.